**`MCP_SANDBOX_PORT` and `MCP_APP_ORIGIN_PORT` (MCP Inspector)**

`MCP_SANDBOX_PORT` sets the port of the sandbox that the MCP Inspector web client uses to render MCP Apps (tools that carry UI). Its default is `6275`. `MCP_APP_ORIGIN_PORT` sets the port of a third listener, called the app origin, and defaults to `6278`. The app origin serves the document of any app whose UI resource declares `_meta.ui.domain`. When the Inspector's web port is exposed or forwarded, both of these ports need to be exposed or forwarded with it.